**Is there a way to look up just one of our organization's access groups through the Claude API?**

I know the ID of a group in our company's Claude organization and want its details from a script. Which call does that?

**Answer:** Use the Get RBAC Group endpoint of the Claude API. An RBAC Group is the API's group object, and this endpoint retrieves a single one of them when you give it the group's ID. The request is `GET /v1/organizations/rbac_groups/{rbac_group_id}`, and it appears among the beta organization endpoints of the API reference. Check your plan first, because the whole RBAC Groups API, this endpoint included, is available to Claude Enterprise organizations only.